**I fetched a checkpoint and some tiles from our Access Transparency log through the Compliance API, and now I need a parser. What am I looking at?**

Those responses follow two C2SP specifications. C2SP tlog-tiles (https://c2sp.org/tlog-tiles) and C2SP signed note (https://c2sp.org/signed-note) together define the wire formats for the log's tiles, entry bundles, and checkpoints. A checkpoint is the signed statement committing to all entries so far, and tiles are static, cacheable pieces holding hashes and entries.

You may not need to write the parser. Tooling built for tlog-tiles can parse the log's checkpoints, tiles, and proofs, and a client that supports ECDSA note keys can compute proofs from hash tiles. The log is in beta, and its response shapes can change.